**The Claude Console as the origin of EFS setup materials**

The Claude Console supplies the materials that a customer runs to set up their own bucket for Enterprise Frontier Safeguards (EFS) on Claude Platform. This holds even when you registered the bucket through the Admin API. For Amazon S3, the materials are a setup file and its commands. For Google Cloud Storage, they are a Terraform file and two `terraform` commands, which carry the customer's user profile ID.